A 503 from the IP allowlist endpoints of the Claude Admin API (beta) means the list couldn't be read, couldn't be saved, or the save couldn't be confirmed. A refused request saves nothing, but a 503 leaves the outcome open: an earlier attempt might have been saved. The same holds after a timeout or an automatic retry. Wait a few seconds, read the list, and then try again. Repeating a write that was already saved changes nothing, provided nothing else changed the list.